The env-var trust layer of the Anthropic Sandbox Runtime (srt) is how TLS clients in a Windows sandbox receive the trust bundle. It covers clients with their own TLS stack: msys2 `curl`, git on its OpenSSL backend, Node and Python. srt passes in the same trust bundle it uses on macOS and Linux through variables that include `NODE_EXTRA_CA_CERTS`, `SSL_CERT_FILE`, `CURL_CA_BUNDLE`, `GIT_SSL_CAINFO` and `CARGO_HTTP_CAINFO`. The bundle path is added to the session's `allowRead` grant so that the sandbox account can open it.